**Q: I tried three Claude models on some typical requests. They all did about the same, so the cheapest wins. What am I missing?**

You tested the median, and the tail decides the bill. On a typical task every model looks similar, which makes the cheapest look best. The cost shows up in the tasks that the cheap model fails. Redo the comparison on the hardest tenth of your Claude API workload.

Hard tasks matter even when nothing fails, because that is where the money goes. In one 20-problem research run, two problems carried 43% of the spend. A sample of ordinary requests would say little about those two.